**A Smart Report vanished from our report list. Can the activity feed tell me whether it was just hidden?**

Search the Compliance API feed (`GET /v1/compliance/activities`) for `claude_insights_report_archived`. That activity records that a Smart Report was archived, and archiving hides the report from the organization's default report list. Either an organization admin or the delegate who ran the report can archive it; a delegate is a member the organization allowed to run reports on a limited scope. The event's `report_id` field, for example "insr_01HX...", tells you which report was archived. Permanent deletion is a different activity, `claude_insights_report_deleted`, so check for that type with the same `report_id` too.